`disableSideloadFlags` is a Claude Code managed settings key that blocks the `--plugin-dir` command-line flag, which otherwise loads a plugin for a single session. An administrator turns it on in the organization's policy like this:

```json
{
  "disableSideloadFlags": true
}
```

On a machine with that policy, running `claude --plugin-dir ./x` exits, and the message that Claude Code prints names `disableSideloadFlags`.